Kenji, an engineering manager, is drafting a memo on whether his group should run its coding agent on company hardware. He wants to know why early adopters bothered, so his memo can be compared against real motives.

Anthropic reported what it saw among organizations in the preview program for Claude Code self-hosted environments, the feature that runs Claude Code sessions on an organization's own infrastructure. Those organizations adopted it for a few key reasons. The first was network access, since sessions run inside the organization's network. The second was customizability, since tools can be pre-installed in the environment. The third was compliance, which in Anthropic's description means that source code and build artifacts stay on infrastructure the organization controls. Kenji can list these three reasons in his memo as Anthropic's observations from its preview program.